The team configuration in Anthropic's elapsed-time measurements on the Claude API is a Claude Opus 5.5 lead agent that can start helper agents of the same model through a tool, with no cap on their number. The lead rarely used that tool. Without the time sentence and clock, it started a helper in 5 of 300 attempts on DRACO, 13 of 1,479 on Humanity's Last Exam (HLE) and none of 280 on an internal physics set. The team results therefore mostly show the lead working alone.